**Rewording a tool's description mid-conversation without losing thinking**

A developer notices a vague description on an `export_report` tool while a conversation with Claude Opus 5.6 is running. Because that model has preserved thinking, editing `tools` can make Claude's thinking invalid and fail the Claude API's prefix check. The edit is harmless when the tool is still invisible to Claude, meaning no message and no tool search result has mentioned it yet and it was declared as deferred. After a first reference, rewriting, adding or deleting it counts as a change. The setting that creates this window is `defer_loading: true`.